Rosa runs a small catering business and has been copying her price list from chat replies into a blank document by hand, fixing the layout each time. She wants a real file she can open and use.

Claude's code execution and file creation feature does this job. Claude runs code inside the conversation and produces a finished file from a request written in plain language. It can create four document types: Excel spreadsheets (.xlsx), PowerPoint presentations (.pptx), Word documents (.docx) and PDF files.

Rosa can ask Claude for a Word document of her menu and an Excel spreadsheet of her prices. When Claude has generated them, she has two ways to keep them: download them directly from the conversation, or save them directly to Google Drive.